"Which instructions does this thing accept?" A freelance contractor building a dialer screen for a recruiting agency asks the question while sketching his code. He keeps mixing up the messages that set things up or issue commands with the notifications that come back.

The Smart Embed Event Contract, a reference file in the phone skill of the Zoom plugin for Claude, keeps the two in separate lists. Its list of core initialization and command messages for Zoom Smart Embed has five entries:

```
zp-init-config
zp-make-call
zp-input-sms
zp-contact-search-response
zp-contact-match-response
```

One quick check helps him sort names: none of these five ends in `-event`, while every emitted event type in the contract does, as in `zp-call-ringing-event`. He can keep the five commands in one module and the event handlers in another.